**How to log a tool call's input as it streams, with the Python Agent SDK**

Setting `include_partial_messages=True` in `ClaudeAgentOptions` makes the Claude Agent SDK yield `StreamEvent` messages, each wrapping a raw Claude API event. Tool calls then arrive piece by piece, so you can report when a tool starts, show its input while it is generated, and note when the call is complete.

Three event types do the work:

1. `content_block_start` marks the beginning. It is a tool call when `content_block` has `type` equal to `"tool_use"`, and the tool's name is in `name`. Save the name and empty your buffer.
2. `content_block_delta` with a delta of type `input_json_delta` carries a fragment of JSON in `partial_json`. Append it.
3. `content_block_stop` marks the call as complete. Text blocks also end with this event, so act only if a tool is current, and then clear it.

```python
from claude_agent_sdk import query, ClaudeAgentOptions
from claude_agent_sdk.types import StreamEvent
import asyncio


async def main():
    options = ClaudeAgentOptions(
        include_partial_messages=True,
        allowed_tools=["Read", "Bash"],
    )
    current_tool = None
    tool_input = ""

    async for message in query(prompt="Read the README.md file", options=options):
        if not isinstance(message, StreamEvent):
            continue
        event = message.event
        kind = event.get("type")

        if kind == "content_block_start":
            content_block = event.get("content_block", {})
            if content_block.get("type") == "tool_use":
                current_tool = content_block.get("name")
                tool_input = ""
                print(f"Starting tool: {current_tool}")
        elif kind == "content_block_delta":
            delta = event.get("delta", {})
            if delta.get("type") == "input_json_delta":
                tool_input += delta.get("partial_json", "")
        elif kind == "content_block_stop" and current_tool:
            print(f"Tool {current_tool} called with: {tool_input}")
            current_tool = None


asyncio.run(main())
```

One exception applies. When a stream is cut off while a tool call's block is open, `content_block_stop` doesn't arrive for that block, and the buffered input should be treated as incomplete.